**Q: In the Claude beta Messages API's computer toolset, I believe a scroll call can hold down something like ctrl while the wheel turns, all in one action. Do I have that right?**

You do. `BetaComputerScrollInput`, the input of the `scroll` action, has a `text` field for a key combination to hold down during the scroll, such as "ctrl", "shift" or "ctrl+shift". It is optional and may be null.

The other optional, nullable field is `coordinate`, an array of exactly two numbers: x pixels from the left edge, then y pixels from the top edge. Here both accompany the required fields:

```json
{
  "scroll_amount": 3,
  "scroll_direction": "up",
  "coordinate": [500, 300],
  "text": "ctrl+shift"
}
```